**How do I get rid of an old Message Batch in the Claude API?**

*I've run a bunch of batch jobs through the Claude API and want to clean some up. Is there an endpoint for removing one?*

Yes. The Message Batches API has a delete operation, which you call with the HTTP DELETE method on the batch's own URL:

```
DELETE /v1/messages/batches/{message_batch_id}
```

Put the ID of the batch you want gone in place of `{message_batch_id}`. One condition applies: the batch has to have finished processing before the API lets you delete it. If a batch is still in progress, cancel it first, and delete it after processing has finished.